A recruiter has already set Claude up with the add-ons she relies on for her work, yet she spends most of her day on job boards in browser tabs. Her question is whether that setup follows her there.

With the new Claude in Chrome side panel, it does. Anthropic announced that the side panel is now a Claude Cowork session, and its changelog tells users that "your skills and connectors come along into the browser." Skills and connectors are the two kinds of add-on that Anthropic names. To use them while browsing, the recruiter opens the side panel in Chrome and holds her conversation there. When Anthropic announced it, the panel was available on Ultra, Max, and Team plans, with a rollout to Pro under way.